**Q: `tunnel_domain` in the MCP tunnel proxy config: do I put our company's hostname there?**

Use the domain that was assigned to the tunnel, not your company's hostname. Each MCP tunnel on Claude Platform (research preview) automatically receives a domain of the form `abcd1234.tunnel.anthropic.com` when you create it, and the Claude Console shows it on the tunnel's detail page.

That value goes in two places: the proxy's `tunnel_domain` setting, and the SAN (subject alternative name) of the server certificate. You need it whether you deploy with programmatic access or with the manual flow. The `abcd1234` part shown here only illustrates the format, so copy your tunnel's actual domain from the detail page.